**Getting the rest of a Claude API usage report**

A single response from Anthropic's Admin API may hold only part of the requested usage data, because the `usage_report/messages` endpoint returns its results in pages. A client authenticated with an Admin API key continues by repeating the same request, with identical dates, filters and grouping, plus one addition. That addition is the query parameter `page`, and its value is copied from the `next_page` field of the response just received. Whether another request is needed at all is signalled by the field `has_more`: when it is false, the report is complete.